# Self-test: effort levels across Claude models

Effort is the Claude Messages API parameter, `output_config.effort`, that trades thoroughness against token use. Its five levels are `low`, `medium`, `high`, `xhigh` and `max`.

**1. A request sends no effort value. Which level runs?**
That depends on the model. Claude Opus 5.5, Claude Sonnet 5.6 and Claude Haiku 5.5 use `medium`. Claude Fable 5.1, Claude Fable 5, Claude Opus 5, Claude Opus 4.8 and Claude Opus 4.7 use `high`. Each default is also where to begin, apart from coding and agentic work on Claude Opus 4.8 and 4.7, which begins at `xhigh`.

**2. You swap Claude Opus 5 for Claude Opus 5.5 and never set effort. What changed?**
Requests now run one level lower. Test several levels on your own tasks instead of inheriting old settings. Claude Opus 5 likewise calls for a fresh sweep on your evals when you arrive from an earlier model.

**3. Claude Opus 5 writes long replies. Does `low` fix that?**
Not reliably. On Claude Opus 5, effort controls thinking volume, so state the length you want in the prompt.

**4. When does Claude Fable 5.1 deserve `xhigh` or `max`?**
For the most capability-sensitive agentic and coding work. It supports all five levels, and routine or latency-sensitive jobs can move to `medium` or `low` after evals confirm quality.

**5. What must be true before Claude Haiku 5.5 runs at `max`?**
Your evals must show a quality gain, as they must for `xhigh`. Thinking must be adaptive, which means omitting `thinking` or sending `thinking: {"type": "adaptive"}`. You should also weigh performance, cost and speed against Claude Sonnet 5.6.